`request-id`, `anthropic-organization-id` and `anthropic-workspace-id` arrive together in the headers of a successful Claude API response. The last one carries the `wrkspc_`-prefixed ID of the workspace that the credential resolved to. A typical set looks like this:

```http
HTTP/1.1 200 OK
request-id: req_018EeWyXxfu5pfWkrYcMdjWG
anthropic-organization-id: 0d0e7a3b-52f1-4c7e-9a51-3f6f2f7c1b9e
anthropic-workspace-id: wrkspc_01JwQvzr7rXLA5AGx3HKfFUJ
```

The workspace header is omitted when the credential resolves to no workspace, as on Admin API requests.